**Our security team logs off in the evening. I assume Tenable Hexa AI can keep working while we're away, correct?**

That is correct, according to the product's Claude Marketplace listing. One of the capabilities it describes for Tenable Hexa AI is "always-on risk reduction." You set autonomous routines, and those routines execute critical exposure management tasks even when your team is offline. The listing presents this as a way of staying ahead of threats during the hours when nobody is at work. Your part is setting the routines; Hexa AI, the agentic AI engine of the Tenable One Exposure Management Platform, then carries them out.